# Four mistaken beliefs about trimming Claude API history

On Claude models with preserved thinking, including Claude Fable 5.2 and Claude Haiku 5.5, the API checks each returned `thinking` block against the conversation that produced it. Client-side changes to earlier turns lose the later reasoning or fail the request. The following beliefs lead to such changes or to wasted effort.

**"A cleared reminder is dead weight, so deleting it saves tokens."** A system message sent with `"clear_at": "next_user_message"` (beta `mid-conversation-system-clear-at-2026-08-21`) costs no input tokens once cleared, and it renders nothing. Deletion saves nothing and breaks the check, since the message still belongs to the record that thinking blocks are compared with. All earlier copies remain, byte for byte.

**"The reminder lasts until the person replies."** It lasts until the next message with the user role. In an agent loop, that can be a message containing only `tool_result` blocks, and such a message clears the reminder just as typed text would.

**"Uploading images to the Files API makes them cheaper."** Referencing an image by `file_id` leaves its token cost unchanged, so it cannot serve as a cap on images. The Files API solves a different problem: content whose bytes could differ from one turn to the next, as happens when a URL is fetched again or an upload is re-encoded.

**"The server can prune any old image."** No server-side mechanism removes an image that sits in a plain user turn. Server-side context editing can clear old tool results, though, and doing so is not a client edit. For that reason, an image that a tool generated or fetched is best returned inside that tool's `tool_result`. This is the second-ranked option for images, behind downscaling them when they first enter the conversation.